A greenhouse-monitoring assistant keeps a status header at the top of the grower's first message and overwrites it with fresh sensor readings before every request. It looks tidy, but the model's earlier reasoning stops verifying.

The Claude API's preserved-thinking prefix check needs the history before a `thinking` block to be unchanged. An opening user message rebuilt from live state (environment, instructions, a session date) is `first_message_rewritten`, kind `blocks_modified` or `blocks_removed`. Taking text out of the opening message of a running conversation is the same break, so deleting the header mid-chat does not help.

The assistant should announce the context once and freeze `messages[0]`. When readings change, it appends a message describing only the delta, such as the new humidity. A file or stored memory that the grower wouldn't expect Claude to trust goes only in a `tool_result` block.